# Decision Guide: Triage for a Failing Zoom Meeting SDK iOS Integration

Before debugging a Zoom Meeting SDK app on iOS in depth, work through the Meeting SDK iOS 5-Minute Preflight Runbook. It belongs to the partner-built Zoom plugin for Claude in the anthropics/knowledge-work-plugins repository, at `partner-built/zoom-plugin/skills/meeting-sdk/ios/RUNBOOK.md`. The file is a recommended operational convention and not a required skill file, and `SKILL.md` is the skill's entrypoint. Two of its later steps serve triage directly: the quick probes and the fast decision tree.

## Run the three probes

- Do initialization and authentication succeed before any attempt to join or start?
- Does the join/start flow complete once on the target platform, with no stale state?
- Do the core media controls for audio, video and share respond to the expected events?

## Match the symptom to a cause

**If the app gets a 401 or a signature error,** examine the claims in the signature that the backend generates, time skew (clocks that disagree), and whether the app credentials are mismatched.

**If the UI loads but the user cannot join,** look for a wrong role, ZAK or password field, or for invalid meeting data. The ZAK is the credential that host start flows use when needed.

**If events behave randomly,** inspect the listeners. The runbook names two causes: listeners that were attached multiple times, and listeners that were detached too early.